**Q: sweep.jsonl in the Claude Cookbooks latency results: how big, how many attempts, caching on or off?**

Caching was on. Every line of `sweep.jsonl`, in the `latency_optimization/results` folder of anthropics/claude-cookbooks, ran with prompt caching enabled, and its `caching` field says "on". The file is about 8.4 MB.

Of the 15,246 task attempts that were run, 15,172 count. They span 3 rounds and 33 settings, and each line is one task attempt. The 74 attempts that do not count were left out by rule: 67 met a cold cache on the first request, and 7 had a request that was tried again.